Notification hooks in Claude Code are commands that run when Claude Code sends notifications. A matcher filters them by notification type. The hooks-patterns reference of the claude-automation-recommender skill (claude-code-setup plugin) describes two matchers in detail: `permission_prompt`, which fires when Claude requests permissions, and `idle_prompt`, which fires when Claude is waiting for input after 60+ seconds idle.